Rewording the `description` fields of a JSON schema, with nothing else touched, does not cost a developer the cached result of schema compilation on Claude 5.5 and earlier models, including Claude Mythos Preview. Altering the structure of the schema does. The cache in question is the structured outputs grammar cache, where the Claude API stores the grammar that it compiles from each schema.